A machine-learning engineer's agent starts a 50-minute preprocessing job in the background. It used to finish, but since an upgrade it stops after half an hour.

His agent uses the Claude Agent SDK for TypeScript, in which the Bash and PowerShell tools accept `run_in_background` and a `timeout`. Before version 0.3.285, `timeout` was ignored for background commands. Version 0.3.285 made it bound them, with a default of 30 minutes and a maximum of 2 hours. When a command is stopped at that limit, the `stopped` task notification says why, which lets him confirm the cause.

The fix is for the background call to carry a `timeout` longer than the job needs, within the 2-hour ceiling. A job that runs beyond two hours cannot be covered by a single background command's `timeout`.